Getting from an Idira Secure Workload Access (SWA) Agent on the host to a first reply from Claude, without a token file, starts at the agent's socket. Point `SPIFFE_ENDPOINT_SOCKET` at it and restrict access, since whoever fetches the workload's JWT-SVID (its short-lived identity JWT) can use the Claude API under that identity. Next, set `ANTHROPIC_FEDERATION_RULE_ID`, `ANTHROPIC_ORGANIZATION_ID`, `ANTHROPIC_SERVICE_ACCOUNT_ID`, and `ANTHROPIC_WORKSPACE_ID`. Last, send a request through an Anthropic SDK client given your fetching function, and see whether Claude answers. Together these steps make up the token provider route to Workload Identity Federation.